# Tutorial: growing one Python web search call in three stages

**Stage one: a working request.** Using the Anthropic Python SDK and the Messages API:

```python
client = anthropic.Anthropic()

response = client.messages.create(
    model="claude-opus-5-6",
    max_tokens=4096,
    messages=[{"role": "user", "content": "What's the weather in NYC?"}],
    tools=[{"type": "web_search_20250305", "name": "web_search", "max_uses": 5}],
)
print(response)
```

The tool entry needs just `type` and `name`. The `max_uses` field, which limits searches in a turn, could be deleted and the call would still be valid.

**Stage two: say where the user is.** Suppose the question becomes "When does the farmers' market open?" from someone in Chicago. A `user_location` object localizes the results. Its `type` has to be `approximate`, and at least one of `city`, `region`, `country` or `timezone` must accompany it. Write `country` as a two-letter ISO 3166-1 alpha-2 code and `timezone` as an IANA time zone ID.

**Stage three: narrow the sources.** `allowed_domains` restricts results to the sites you list. Each entry omits the scheme and may include a path.

```python
tools = [{
    "type": "web_search_20250305",
    "name": "web_search",
    "max_uses": 5,
    "allowed_domains": ["example.com/blog", "trusteddomain.org"],
    "user_location": {
        "type": "approximate",
        "city": "Chicago",
        "region": "Illinois",
        "country": "US",
        "timezone": "America/Chicago",
    },
}]
```

If your goal is to shut out a few sites while leaving the rest open, replace that list with `blocked_domains`, whose domains never contribute results.

Two edits to this definition would earn a 400 error: adding `blocked_domains` while `allowed_domains` is still present, and putting an unsupported code in `country`.